**Q: I'm weighing whether the Claude Tag API is worth adopting. What is it good for, and could we stop using claude.ai for admin work altogether?**

The Claude Tag API (beta, Claude Enterprise organizations only) manages Claude Tag, which is Claude answering mentions in Slack. It fits five kinds of need:

- Turning Claude on only in channels you have approved
- Keeping the configuration in version control
- Managing Claude Tag with Terraform
- Auditing Claude Tag settings
- Having a script give a channel its tools

It won't replace claude.ai completely. Certain tasks remain there, and connecting a Slack workspace is one of them. Expect to make the Slack connection in claude.ai and then use the API for channel and workspace configuration.